**`zoom-docs-mcp`, the dedicated Zoom Docs server**

`zoom-docs-mcp` is a separate MCP server at `mcp.zoom.us`, bundled with the partner-built Zoom plugin for Claude and purpose-built for creating and retrieving Zoom Docs. The plugin's `zoom-mcp` skill says to use it, rather than the main `zoom-mcp` server, to create or fetch a Zoom Doc. The official Zoom Docs MCP page documents two tools:

```text
create_file_with_content
get_file_content
```